A plant person who reads the word "updated" stops checking, so the word must be true whenever it is printed. From that reasoning follows a strict test: a skill may report an update only if the publish call in the current run gave back a URL, and the line reporting it must name both the dashboard and that URL. Planning to publish, trying to publish, or having published the day before falls short. Anthropic's Claude for Manufacturing plugin gives its skills this rule in `live-dashboard.md`.